**Putting Zoom meetings inside a desktop Electron app**

A developer who wants Zoom meetings to run inside a desktop Electron application has a dedicated flow in the Zoom plugin for Claude. That partner-built plugin, which supports planning, building and debugging Zoom integrations, is published in the GitHub repository anthropics/knowledge-work-plugins. Among the use cases filed under its general skill, the one written for this purpose is named Electron Meeting Embed.